The `continuation` helper below prepares the first retry in fallback credit recovery (Claude Platform beta, header `fallback-credit-2026-07-01`, Python SDK). It turns a refused response's content into an `assistant` message, removing `tool_use` blocks and trimming trailing whitespace when the last remaining block is text:

```python
def continuation(content: list[BetaContentBlock]) -> BetaMessageParam:
    blocks = [block for block in content if block.type != "tool_use"]
    if blocks and blocks[-1].type == "text":
        blocks[-1] = blocks[-1].model_copy(update={"text": blocks[-1].text.rstrip()})
    return {"role": "assistant", "content": blocks}
```

The result goes after the original messages, and the request is sent to the other model with the refusal's credit token.